**Q: My MCP client got a `requestState` that looks like base64. Can I decode it and show the user what's going on? It seems harmless.**

No. In the MCP 2026-07-28 specification, `requestState` is an optional field of an `InputRequiredResult`, the result a server sends when it needs additional input before finishing a request. The field is an opaque string meaningful only to the server, and clients MUST NOT inspect, parse, modify or make any assumptions about its contents.

Servers are free to encode the state in any format: base64-encoded JSON, an encrypted JWT and serialized binary are all examples. What one server happens to send tells you nothing about what another will send. Your client's job is to hold the string and echo its exact value back when it retries the original request.